**Q: If an MCP resource list can't differ per connection, am I forced to show every caller everything, even callers with narrower permissions?**

No. The Model Context Protocol (MCP) 2026-07-28 specification allows the set returned from `resources/list`, the request that clients use to discover resources, to vary by the authorization presented on the request. Your server MAY, for example, return only the resources that the caller's granted scopes permit.

This fits with the per-connection rule because credentials are per-request input, not connection state. Filtering on the credentials that accompany a given request is permitted. The set still MUST NOT vary per-connection or as a side effect of other requests on the connection, so base the filtering on the authorization presented with each `resources/list` request.